**Q: Pay period ends the 31st, pay date is the 4th. How does the payroll-prep skill in Anthropic's Small Business plugin want that booked?**

That period sits in two months, so Claude is told to ask once whether the business accrues, that is, books wages in the month the work happened. Cash is posted to the pay date. If the business accrues, the wages are split. If it does not, Claude is told not to invent accrual entries for books that have never had them. Posting the whole entry to the period end date, on the logic that the work happened then, is the listed mistake. A wrong guess either understates the month's labor cost or lands the cash in the wrong period.